**A draft that sounds right and shows its weak spots**

Ravi, a founder who still runs product at a clinic scheduling startup, got a feedback brief from Claude Cowork. The layout and tone didn't match the one his team liked last spring, and he couldn't tell which findings deserved a second check, so he reread everything.

Two practices improve the next draft. First, Ravi drops last spring's brief into the working folder, the folder on his machine that Claude reads from and writes to. Given an example he likes, Claude matches its structure and voice. Second, he adds one line to his prompt:

```
flag anything you're not confident about
```

The flags show him where to look first when he reviews the draft.